`ad_count: 0` on a successful `quickdesign spy add` has two possible causes. In the first, the brand has no active Meta ads, which the QuickDesign skill says is common for premium or editorial brands like Aimé Leon Dore; the new row in the Spy Brands ad library is fine and there is nothing to scrape. In the second, the initial `fetchEnrichAndSaveBrandAds()` scrape silently failed or timed out, most often with a 504 on the Playwright fallback path.